Each time the workspace VM reports an installed endpoint security (EDR) package, Claude Desktop on 3P (third-party deployments) exports an event about it. Raising the `otlpDesktopLogLevel` threshold does not remove it: `debug`, `info`, `warn` and `error` all send it, and only `off` does not. An administrator who wants the other desktop events without this one filters by name, and the name is `lam_vm_edr_extension_install_completed`.